`GET /v1/memory_stores/{memory_store_id}/memories`, the ListMemories operation of Claude Managed Agents (beta), returns items of two possible types: `Memory` and `MemoryPrefix`. Client code should therefore handle both and not assume that every item is a memory, which is a text document stored at a `path` in a persistent memory store. The results can be narrowed with the filters `path_prefix` and `depth`.

```http
GET /v1/memory_stores/{memory_store_id}/memories
anthropic-beta: agent-memory-2026-07-22
```